**We're sketching a team in Claude Managed Agents and would rather not run everyone on Opus. Can each role get a different Claude model, and what split makes sense?**

Each role can. In a Managed Agents (beta) multiagent session, every agent runs in its own thread with the model from its own config, set through `model=` in the Python call `client.beta.agents.create`. One workable split for code changes:

- Engineering lead, which plans, edits and integrates reports: `claude-opus-5-6`
- Concurrency reviewer, read-only: `claude-sonnet-5-6`
- Test writer: `claude-sonnet-5-6`

For a document pipeline, a fast extractor that writes one JSON file per input document can run on Claude Haiku 5.5 (`claude-haiku-5-5`). The lead rosters these specialists by agent ID in its `multiagent` config, and all of them share the session's container and filesystem despite running different models.